**Q: Can someone show me prompt-based hooks that check shell commands and file changes before Claude Code runs them?**

The migrated `hooks.json` in the plugin-dev toolkit's hook migration guide has two such entries under `PreToolUse`. Each has `"type": "prompt"`, so an LLM evaluates the prompt text and no script runs. The first entry uses the matcher `Bash`, and the second uses `Write|Edit`:

```json
"PreToolUse": [
  {
    "matcher": "Bash",
    "hooks": [
      {
        "type": "prompt",
        "prompt": "Validate bash command safety: destructive ops, privilege escalation, network access"
      }
    ]
  },
  {
    "matcher": "Write|Edit",
    "hooks": [
      {
        "type": "prompt",
        "prompt": "Validate file write safety: system paths, credentials, path traversal, content secrets"
      }
    ]
  }
]
```

The Bash prompt covers destructive operations, privilege escalation and network access. The file prompt covers system paths, credentials, path traversal and secrets in content.